An external auditor has asked a controller at a manufacturing group to support the movement in three related warranty reserve accounts for one subsidiary over the past month. The controller wonders what he must supply to get a draft started.

The roll-forward skill in the month-end-closer plugin of Anthropic's anthropics/financial-services repository is meant for two uses: month-end close packages and audit support. His request falls under the second. The skill needs three inputs: an account (or account group), an entity and a period. Because an account group is accepted, he can give the three reserve accounts together, name the subsidiary as the entity and give the month as the period. Claude then produces a roll-forward, a schedule that ties the beginning balance to the ending balance. The result is a draft staged for human sign-off, and the controller remains responsible for verifying it.